One busy subagent can use up spending room that its sibling threads would otherwise have had in a multiagent Claude Managed Agents session, because no cap can be set on an individual thread. Each thread is priced at its own served model and pauses independently, but all of their list-price consumption counts against the same shared session budget.